**The `.agents/skills/` directory in VS Code**

`.agents/skills/` is the directory where VS Code looks for Agent Skills by default. An Agent Skill is a folder containing a `SKILL.md` file, and each skill folder goes inside this directory. The path is relative to the root of the project. A skill named `roll-dice`, for example, is created as this file:

```
.agents/skills/roll-dice/SKILL.md
```